Migrating to Claude Fable 5 calls for preparation for long turns, since requests on hard tasks at higher effort settings can last many minutes and autonomous runs can last hours. Three things should be adjusted before the migration: client timeouts, streaming, and the progress indicators shown to users. Developers should also consider restructuring the harness, the code that drives the model, so that it checks on runs asynchronously instead of blocking. Scheduled jobs are one way to do that.